Ahmed, who runs internal enablement at a bank's technology arm, wants to offer coaching to the people sending the fewest claude.ai chat messages. When he sorts by message count, the heaviest users appear first.

That is the default behavior of `order` on List User Activity (`GET /v1/organizations/analytics/users`, Claude API beta organization analytics). The parameter takes `asc` or `desc`. It defaults to `asc` for the endpoint's sort column and to `desc` when `order_by` names a metric, which produces a top-N ranking. Ahmed reverses it explicitly:

```http
GET /v1/organizations/analytics/users?date=2026-04-21&order_by=chat_metrics.message_count&order=asc
```

The direction applies to `order_by`, or to the default sort field, `email_address`, when `order_by` is left out. Sending `order` without `order_by` returns 400 if the request also has `group_by[]`. He needs a Claude Enterprise plan and a `read:analytics` key.